Developers who want to run Anthropic's re:Invent 2025 coding agent locally use a separate code path that leaves out AgentCore:

```bash
make launch-local
```

The riv2025-long-horizon-coding-agent-demo project offers neither a dev tier nor a staging tier. The suffix on the CloudFormation stack name and the Secrets Manager paths are governed by `ENVIRONMENT` in the Makefile, and in practice there is a single, production environment called `reinvent`.